When several teams contribute to one agent, Anthropic has seen a two-level eval structure work: a central team owns one shared end-to-end set, and every team that writes a skill ships a smaller eval with it. Either kind has to be created at some point, whether it is the central team's first end-to-end set or a single team's small one. The Claude API skill that can help with both is `/claude-api build-eval`.